**Decision Guide: What Happens When a Validation Check Fails**

The prior-auth-review-skill, found in plugins/healthcare/skills/prior-auth of Anthropic's anthropics/healthcare repository, checks the medical necessity of prior authorization requests against coverage policies and writes authorization decisions with supporting rationale. A decision policy rubric, stored in `references/rubric.md`, determines the outcome when a validation check fails. Two outcomes matter here: DENY, a refusal, and PEND, which comes with documentation requests and a submission deadline.

The quick summary in the skill's SKILL.md sorts cases as follows:

- **Did provider verification fail, is a code invalid, or are criteria NOT_MET?** These fall under STRICT policies, which lead to automatic DENY.
- **Is the evidence insufficient, or is a policy missing?** These fall under LENIENT policies, which lead to automatic PEND.
- **Is the case unclear?** The default fallback is PEND.

The README describes default behavior differently from that summary. It says: "In default mode, AI recommends APPROVE or PEND only - never recommends DENY."

**If your organization needs other logic,** edit `references/rubric.md`. That file holds the complete STRICT vs LENIENT policy matrix, the decision logic flow and pseudocode, the override authority rules, and customization examples for lenient mode, strict compliance mode and auto-approval mode.

**Whatever the rubric yields,** the README treats the result as a draft recommendation. Appropriate professionals must review and confirm it, users may accept, reject or override it with documented justification, and full responsibility for final authorization decisions stays with the payer organization.